**Q: I've been matching Batch API results to my test cases by position in the list. Result 0 goes with request 0, doesn't it?**

Don't rely on that. Batch API results can arrive in any order, so position can't tell you which request an answer belongs to. Give each request a `custom_id`, a label that you use to match results back to requests, and make sure it's unique within the batch. If each eval case goes to several models, the case ID alone would repeat, so join the case ID to the model name. Case r041 sent to Claude Haiku 4.5 becomes `r041_claude-haiku-4-5`. In Python, you can build the label like this:

```python
"custom_id": f"{case['id']}_{model}"
```